Texts that go out at night, messages sent twice, no stop once a contact has replied, missing consent, gaps and dead ends are all mistakes a GoHighLevel workflow can contain. The Workflow Builder for GoHighLevel plugin in the Claude marketplace has a skill that checks a workflow for problems like these and supplies a fix for every one. That skill is audit-automation.